A golf resort runs its own semantic lookup over clubhouse functions. The index and the list sent to Claude are maintained by different people, and the index gained `reserve_caddie` first. The lookup returns that name, and the next request fails with a 400.

In a custom tool search implementation on the Claude API, the developer's search tool returns `tool_reference` blocks, and these carry a name with no schema. Every referenced tool must have a corresponding definition in the top-level `tools` parameter, which is what the API expands for Claude. The definition normally has `defer_loading: true`, so it stays out of the context window until discovered:

```json
{
  "name": "reserve_caddie",
  "description": "Reserve a caddie for a tee time",
  "input_schema": { "type": "object" },
  "defer_loading": true
}
```

Building the index and the `tools` array from one catalog keeps the names matched.